**`File starts with the UTF-16LE byte-order mark (FF FE) but has an odd number of bytes`**

Claude Code displays this error about a file whose first bytes, FF FE, are the byte-order mark for UTF-16LE (UTF-16 little-endian), while the file's total byte count is odd. The problem to correct is the length. Ask Claude to fix the file's length with a shell command. This recovery is the same in the Claude Code CLI, the Desktop app and cloud sessions.